**Q: How does a K–2 science lesson from `k12-lesson-plan-creation` open, and what do the kids actually do first?**

It opens with the Launch Phenomenon (5–10 min). In Anthropic's `k12-lesson-plan-creation` skill, the teacher shows or does the phenomenon directly, something students can observe, touch or watch, and does not explain it. The teacher asks "What do you notice? What do you wonder?", records students' observations and questions, and posts the lesson's driving question in simple language.

The Investigation (15–20 min) follows. It is hands-on: students observe, sort, measure or build, generating concrete data or observations relevant to the phenomenon. Instructions are brief, visual and modeled. Students record through drawing and simple labels, not fill-in-the-blank worksheets.